A university's systems programmer, Deepak, wrote a nightly job that copies each staff role's permissions into a spreadsheet. One role has well over a hundred entries, and the job keeps making many small requests of 20 rows each to get through it.

Twenty is the default page size of the Claude API's List RBAC Role Permissions endpoint, `GET /v1/organizations/rbac_roles/{rbac_role_id}/permissions`, which lists what an RBAC (role-based access control) Role grants. The optional `limit` query parameter sets the number of items per page and accepts values from 1 to 1000. Deepak raises it:

```bash
curl "https://api.anthropic.com/v1/organizations/rbac_roles/$RBAC_ROLE_ID/permissions?limit=1000" \
    -H 'anthropic-version: 2026-10-21' \
    -H "Authorization: Bearer $ANTHROPIC_API_KEY"
```

Leaving `limit` out returns to 20 per page, and 1000 is the maximum. The endpoint belongs to the RBAC Roles API, which only Claude Enterprise organizations can use.